Turning quantities of 100, 500 and 1,000 into a single figure of 533 destroys what the downstream `quote-build` skill exists to do. Unit price falls with volume because setup cost is amortized across quantity, and quantity breaks exist for that same reason. On these grounds, averaging either a range or a set of price breaks is forbidden to Claude by the customer-inquiry-intake skill in Anthropic's Claude for Manufacturing plugin.